Tomasz, a data engineer, opens the settings menu in Claude Code, changes an option to see what it looks like, and presses Esc expecting the change to be thrown away. The next time he looks, the new value is still there, and he wonders whether he hit a bug.

It is the intended behavior. Claude Code 2.1.183 (June 19, 2026) changed how toggles in the `/config` menu respond to keys. After that release, Enter and Space both changed the selected setting, and Esc saved the changes and closed the menu. Earlier versions reverted on Esc, which is the habit Tomasz brought with him.

On 2.1.183 or later, he shouldn't count on Esc as a cancel key in `/config`. To undo an experiment, he selects the setting again and uses Enter or Space to change it back before leaving with Esc.